**Which metric should I use for a streaming or thinking-display change?**

*We're changing what our Claude API app shows while the model thinks. Is total response time enough to judge it?*

No. The main measurement for a streaming or thinking-display change is the time until the user first sees anything. Keep two more numbers next to it: time to first text and time to finish. You need them because a display setting can fill the screen earlier and still make the answer itself arrive later, which the first number alone would hide.

Run your eval as well, meaning your quality test on representative tasks. These settings look cosmetic, but they get the same eval as any other latency lever.